`description` is an optional string in a Model Context Protocol (MCP) `ResourceTemplate`, the type that describes a template for resources on a server. In schema version 2026-07-28, it states what the template is for. Clients can use the text to improve the LLM's understanding of available resources, so it works like a "hint" to the model.

```json
{
  "uriTemplate": "file:///{path}",
  "name": "Project Files",
  "description": "Access files in the project directory"
}
```